The curl install script for the `ant` CLI, the Claude API's command-line tool, also handles updates and specific versions. Running the install command a second time updates a curl installation:

```bash
curl -fsSL https://platform.claude.com/install/ant.sh | sh
```

Adding a version number installs that release instead. Versions are listed on the GitHub releases page at github.com/anthropics/anthropic-cli/releases, and this example selects 2.24.0:

```bash
curl -fsSL https://platform.claude.com/install/ant.sh | sh -s 2.24.0
```